The team behind a translation service for museums keeps a config file of Claude model IDs, and a new engineer needs to know which of them can decide per request how much to reason. That feature is adaptive thinking, and it is stable on these models:

- Fable: `claude-fable-5-2`, `claude-fable-5-1`, `claude-fable-5`
- Mythos: `claude-mythos-5-2`, `claude-mythos-5-1`, `claude-mythos-5`, `claude-mythos-preview`
- Opus: `claude-opus-5-6`, `claude-opus-5-5`, `claude-opus-5`, `claude-opus-4-8`, `claude-opus-4-7`, `claude-opus-4-6`
- Sonnet: `claude-sonnet-5-6`, `claude-sonnet-5-5`, `claude-sonnet-5`, `claude-sonnet-4-6`
- Haiku: `claude-haiku-5-5`

Any entry in the config that matches one of these IDs can take `thinking` set to `{"type": "adaptive"}`. Claude then determines for each exhibit label or catalog essay whether to think and for how long. The engineer checks the full ID, since support is listed by model version and `claude-haiku-5-5` is the only Haiku model on the list.